# What carries over from the Claude API to Amazon Bedrock

Developers who already know the Messages API keep most of that knowledge when they move to Claude in Amazon Bedrock on the `bedrock-mantle` endpoint. The request body has the Claude API's shape, with fields such as `model`, `max_tokens` and `messages`, and streaming uses standard server-sent events (SSE). The address is specific to AWS and contains the region: `https://bedrock-mantle.{region}.api.aws/anthropic/v1/messages`.

The client is also specific to Bedrock. Each Anthropic SDK offers a Bedrock package or module with a "Mantle" client, and each language spells its region option in its own way:

| Language | Client | Region option |
| --- | --- | --- |
| Python | `AnthropicBedrockMantle` | `aws_region` |
| TypeScript | `AnthropicBedrockMantle` | `awsRegion` |
| C# | `AnthropicBedrockMantleClient` | `AwsRegion` |
| Go | `bedrock.NewMantleClient` | `AWSRegion` in `bedrock.MantleClientConfig` |

A program can leave the option out and set the `AWS_REGION` environment variable instead.

Python shows the pattern in a few lines. Bedrock support is the `bedrock` extra of the `anthropic` package, and the client class is imported from `anthropic` itself.

```bash
pip install -U "anthropic[bedrock]"
```

```python
from anthropic import AnthropicBedrockMantle

client = AnthropicBedrockMantle(aws_region="us-east-1")

message = client.messages.create(
    model="anthropic.claude-opus-5-5",
    max_tokens=1024,
    messages=[{"role": "user", "content": "Hello, Claude"}],
)

print(next(block.text for block in message.content if block.type == "text"))
```

Amazon Bedrock sets access criteria per model, so the AWS account needs model access enabled for `anthropic.claude-opus-5-5` before this call.